A furniture retailer plans to move its product-question chatbot to Claude Opus 5.6 on Monday. The lead developer has updated the code and asks whether anything about the company's account could block the launch.

The item to confirm is data retention. Claude Opus 5.6 requires 30-day data retention unless an organization is eligible to use it with zero data retention (ZDR). On the Claude API, requests that don't meet the requirement return a 400 error. The next step depends on the organization's arrangement:

* **Standard data retention:** Nothing changes.
* **Enterprise Frontier Safeguards ZDR:** The organization can use Claude Opus 5.6 under this arrangement.
* **Legacy ZDR:** This covers any other ZDR arrangement. Not every organization can use the model under it, and some need approval or must accept terms first.

If the retailer turns out to be on Legacy ZDR, it should check eligibility before moving any traffic.